**Q: We have lots of tests, so I figure they all come along when we port to a new language with the Claude Code Migration Kit. True?**

Only some of them do. According to the feasibility prompt (`prompts/00-feasibility.md`) in Anthropic's Claude Code Migration Kit, tests that hit the public surface come with you, while tests that import internals die with the old language. The report counts both kinds and gives three examples of each.

The prompt calls this "a gate, not an observation." Its reasoning is that a migration has no exit condition without a judge, meaning something that runs against both the old code and the new code through the public surface. The question is whether enough tests survive to be that judge.